A founder's forecast for her company stops after five years, but she expects the business to keep producing cash long afterward. She asks her adviser how those later years get counted.

That later amount is the terminal value. The dcf-model skill in Anthropic's anthropics/financial-services GitHub repository, which instructs Claude on building discounted cash flow models, names the perpetuity growth method as its preferred way to compute it. The final year's free cash flow (FCF) is grown by one more year. The result is then divided by the gap between WACC (the weighted average cost of capital) and the terminal growth rate:

```
Terminal FCF = Final Year FCF × (1 + Terminal Growth Rate)
Terminal Value = Terminal FCF / (WACC - Terminal Growth Rate)
```

The skill attaches a critical constraint: terminal growth must be less than WACC, since otherwise the value is infinite. Her adviser should confirm that inequality before relying on the figure.